Claude 3.5 Haiku's move into production at Apollo, a sales engagement platform, was followed by higher retention. Tyler Phillips, Apollo's AI Product Lead, said: "When we deployed it in production, we saw a drastic retention spike, from 20% to 23%, solely driven by the model change." The attribution to the model alone is Phillips's claim. Anthropic's customer story about Apollo separately lists a 15% increase in customer retention rates among the results with Claude.